If your AI security server never sees a frame about tool calls or files, check the organization's settings first. In Inference hooks (Claude Enterprise only), Anthropic sends a frame for a model response with tool calls only when **Validate tool calls** is turned on. A frame for a file covered by a file check requires **Check files**. Build the verdict server so that it works with whichever subset arrives, because an organization may get some frame kinds without getting the rest.